Cloud platform access to Claude is governed by the access controls of the team's cloud account. Identity and access management, abbreviated IAM, is an example of such controls, and they determine who can use Claude on that platform. Each platform has its own page with the details, listed under "Claude API versus cloud platforms" on the Claude API overview page.